**Q: I'm new to this. What does a user actually do that makes a scheduled task a Claude Code one, and why would that matter for our Compliance API export?**

A user creates a Claude Code cloud scheduled task through choices in the scheduled task form. Examples are adding a repository, a GitHub event trigger, or an API trigger.

The distinction affects what a Claude Enterprise organization can retrieve. The Compliance API's remote session list, which enumerates cloud sessions, returns cloud runs of Cowork scheduled tasks but leaves out most runs of Claude Code cloud scheduled tasks. So if someone adds a GitHub event trigger in that form, expect most of the task's runs to be absent from the list. A run that belongs to a project in the new projects experience can still appear.